The credit token in fallback credit has an expiry of 5 minutes. Fallback credit is a Claude Platform beta (header `fallback-credit-2026-07-01`) whose token comes with a refusal and lets a retry on another model pay the cache read price for tokens the refused request read from cache. The retry should go out inside that window. Once the token has expired, the retry pays the cache write price.